Family historians use a genealogy tool to ask which of two census records more likely matches an ancestor. The developer chose `claude-sonnet-5-6` and expected to watch Claude's reasoning unfold live. Instead the reasoning pane stays empty for a stretch and then fills in.

This is how the model delivers streamed thinking summaries on the Claude API. A request gets the summary, a readable account of Claude's thinking, by setting `display` to `"summarized"` in the `thinking` parameter. Claude Sonnet 5.6 and Claude Opus 5.6 send that summary late, after the reasoning has finished. A streaming loop that prints each `thinking_delta` event as it comes can only print the summary after the pause, so rewriting the loop won't make it appear sooner.

To give researchers something to look at while they wait, the developer can use thinking titles, which show status during the pause. Claude can also skip thinking entirely and start with text.